Wen, a support engineer at an online retailer, once exported a whole month of tickets and code changes for an outage that lasted one afternoon. The list of possible causes ran for pages, and most entries had nothing to do with the incident.

For an incident review in Claude Cowork, the remedy is a time range in the prompt. Wen asks for bounded inputs with wording like this:

```
Pull the war-room thread, tickets from the impact window, deploys from the prior 24 hours, and direct customer quotes.
```

The impact window is the period when customers were affected, and the war-room thread is the channel where the team handled the incident. With these limits, the incident's timestamps bound both tickets and deploys, and the list of suspect changes stays short and relevant.